Developers, rather than Anthropic, determine which tools a plugin makes available, and Anthropic cannot confirm that the tools will behave as intended or stay the same. Users are accordingly told to limit themselves to plugins from developers they trust. This caution appears on the Claude marketplace page for Campaign Monitor, the plugin for reporting on, auditing and drafting marketing campaigns.